A commercial counsel, Amara, has a forty-page supplier contract open on one screen and her company's negotiation positions on the other. She needs to find where the two disagree, mark up the language, and explain to the procurement lead what the differences mean for the business.

The `/review-contract` skill in Claude's Legal plugin covers those three jobs. A skill teaches Claude to perform one task, and this one reviews a contract against the organization's negotiation playbook. It flags deviations, generates redlines, and provides business impact analysis.

Amara adds the Legal plugin once. Afterward she can type `/review-contract` in any chat to run it. She can also customize the plugin so the skill follows her team's process. As with any result from Claude, she reads and evaluates the review before using or sharing it.